**Caught an error while streaming from the Claude API and `status_code` says 200. Bug?**

That's expected. The API returned 200 when the stream began, and a later failure comes as an error event within the stream. The resulting error's HTTP status is that same 200, or it is missing.

This affects which branches match. A branch for one HTTP status, like `anthropic.RateLimitError` for 429 in the Python SDK, doesn't catch an error event. Neither does a branch for one error code's class, like `anthropic.EnforcedSpendLimitReachedError`. Catch the general type instead, which is `anthropic.APIStatusError` in Python, and decide based on the error's `error.type`. Python exposes it as `e.type`, so a check reads `if e.type == "overloaded_error":`. Use the latest version of the SDK for this pattern.